**Worked Example: A Conference Morning with the RainFocus Connector**

Suppose an event manager is running a conference on RainFocus, the event marketing and management platform, and has added the RainFocus connector to Claude. Each request below uses a capability stated in the connector's Claude marketplace listing.

*First request: "Find the attendees from this company."* The connector lets Claude look up attendees by company. The manager could also have searched by name, by email, or by a custom attribute, which are the other three lookup options.

*Second request: "How is check-in going, and what is the capacity of the keynote room?"* Monitoring on-site check-in status and checking session and room capacity are both listed abilities, along with looking up speakers, querying schedules and room assignments, and reviewing exhibitor and booth records. The listing says this information is live from the event, with no CSV exports or manual API wiring.

*Third request: "Which sessions are drawing the most interest, and is any speaker double-booked?"* Claude can check session attendance and interest data to spot demand patterns across sessions. It can also identify scheduling conflicts across speakers or sessions.

*Fourth request: "Check availability in the meeting program, then set up a meeting and add two participants."* Checking availability for meeting programs is a listed capability. Creating the meeting and adding participants change data, and write actions depend on the organization's RainFocus admin, who enables them tool by tool. The same condition covers the other listed write capabilities: updating exhibitor and booth records, including staff assignments, creating and updating accounts, and managing registration codes.